**`follow_up_response` in the support chatbot**

`follow_up_response` holds the result of the second Claude API request that Anthropic's Python support chatbot makes during a tool turn. It is produced once the `tool_result` message (the tool's output) is in the history. Because it goes through `generate_message`, the chatbot's wrapper around `messages.create`, it uses the same `system` and `tools` as the first request.

```python
follow_up_response = self.generate_message(
    messages=self.session_state.messages,
    max_tokens=2048,
)
```

Its text is saved as an assistant message and returned to the customer.